An engineer at a radio station has patched a GPLv3 audio tool for his own editing work and gives no copies to anyone. He wants to know whether the patch obliges him to do anything.

Section 2 of the GNU General Public License v3.0 lets a licensee make, run and propagate covered works that they do not convey, without conditions, so long as their license otherwise remains in force. A covered work is the unmodified Program or a work based on it. To "convey" means any propagation that enables other parties to make or receive copies. While he conveys nothing, no conditions apply to his patched version.

He cannot sublicense it, though. GPLv3 states that sublicensing is not allowed and that section 10 makes it unnecessary. The anthropics/skills repository carries this license text in `THIRD_PARTY_NOTICES.md`, for FFmpeg 7.0.2.